**I build my agent inside the same method that handles a user's click. Is that the intended pattern?** Agents felt like throwaway config to me, so my C# handler creates one through Claude Managed Agents and starts a session right away.

That isn't the intended pattern. Agents in Managed Agents (beta) are persistent, so an application creates an agent once and refers to it by ID afterwards. Move `client.Beta.Agents.Create` and `client.Beta.Environments.Create` into setup code and save both IDs. The click handler then only starts a session from the saved values, here `agentId` and `environmentId`:

```csharp
var session = await client.Beta.Sessions.Create(new()
{
    Agent = agentId,
    EnvironmentID = environmentId,
});
```

Creating them in code is the fallback. The recommended route is to define agents and environments as version-controlled files and sync them with `ant apply`.